**Q: Can someone post a full workflow where commenting `@claude` gets Claude to do the work?**

Save this Claude Code GitHub Action workflow as `.github/workflows/claude.yaml`:

```yaml
name: Claude Code
on:
  issue_comment:
    types: [created]
  pull_request_review_comment:
    types: [created]
jobs:
  claude:
    if: contains(github.event.comment.body, '@claude')
    runs-on: ubuntu-latest
    permissions:
      contents: write
      pull-requests: write
      issues: write
      id-token: write
      actions: read
    steps:
      - uses: actions/checkout@v6
        with:
          fetch-depth: 1
      - uses: anthropics/claude-code-action@v1
        with:
          anthropic_api_key: ${{ secrets.ANTHROPIC_API_KEY }}
          claude_args: "--max-turns 5 --model claude-sonnet-5"
```

It listens on PR comments and issue comments, and the `if` condition runs the job only when the comment contains `@claude`. The `claude_args` string caps the agent loop at five turns and selects `claude-sonnet-5`. When someone writes `@claude implement the spec in the linked Linear issue` on a pull request, Claude pushes commits and posts comments describing what it did.